**Q: What does a "beta header" actually do for me on the Claude API? Can I skip it?**

A beta header gives your request access to experimental features and new model capabilities before they become part of the standard API. You can't skip it for a feature that requires one. Per-message effort, which changes the effort level partway through a conversation on select models, requires `mid-conversation-output-config-2026-07-01`. The Python SDK takes it in `betas`:

```python
client = anthropic.Anthropic()

response = client.beta.messages.create(
    model="claude-opus-5-6",
    max_tokens=4096,
    output_config={"effort": "high"},
    messages=[
        {"role": "user", "content": "Outline a database backup plan."},
        {"role": "assistant", "content": "1. Dump nightly. 2. Copy offsite. 3. Test restores."},
        {"role": "system", "content": [], "output_config": {"effort": "low"}},
        {"role": "user", "content": "Give that plan a short title."},
    ],
    betas=["mid-conversation-output-config-2026-07-01"],
)
```

Without the header, this request returns a 400 error saying `Extra inputs are not permitted` for the system message's `output_config`.